Ahead of a meeting with an allocator, an investor relations team can receive three things compiled by an agent: likely questions, recent communications and the history of the relationship. When the meeting is over, the same agent records notes and follow-ups in the customer relationship management (CRM) system. Anthropic outlines this in "The AI investment firm" under the heading "Preparing for meetings and handling investor requests."